Knitters who ask a pattern app for a custom sweater watch a spinner while Claude writes hundreds of rows of instructions into a tool the developer defined for saving patterns. The developer wants the rows to appear as Claude composes them.

The Claude API feature for this is eager input streaming, also known as fine-grained tool streaming. It works on user-defined tools and lets the application show a long tool input while the model is still writing it.

Two cautions come with it. The input may reach the app as invalid JSON, and the app has to handle that case before it runs the save tool. Anything shown early should also be limited to actions that can be undone: a preview of the rows on screen qualifies, while ordering the yarn does not.